An A4 page image of 1075x1520 pixels is reduced to 924x1307 for a standard-resolution-tier Claude model, so a table corner that Claude reports at (462, 653.5) sits at (537.5, 760.0) in your upload. Getting from one pair to the other in Python means computing the reduced size, normalizing the point against it, and scaling up to the original. The function below wraps those steps around the `resized_size` helper. Set `max_edge=2576` and `max_tokens=4784` when the Claude API call went to a high-resolution-tier model.

```python
import math


def count_image_tokens(width: int, height: int) -> int:
    return math.ceil(width / 28) * math.ceil(height / 28)


def resized_size(
    width: int,
    height: int,
    max_edge: int = 1568,
    max_tokens: int = 1568,
) -> tuple[int, int]:
    def fits(w: int, h: int) -> bool:
        return (
            math.ceil(w / 28) * 28 <= max_edge
            and math.ceil(h / 28) * 28 <= max_edge
            and count_image_tokens(w, h) <= max_tokens
        )

    if fits(width, height):
        return (width, height)
    if height > width:
        resized_h, resized_w = resized_size(height, width, max_edge, max_tokens)
        return (resized_w, resized_h)

    aspect_ratio = width / height
    lo, hi = 1, width
    while lo + 1 < hi:
        mid = (lo + hi) // 2
        if fits(mid, max(round(mid / aspect_ratio), 1)):
            lo = mid
        else:
            hi = mid
    return (lo, max(round(lo / aspect_ratio), 1))


def to_original(x, y, original_width, original_height, max_edge=1568, max_tokens=1568):
    resized_w, resized_h = resized_size(
        original_width, original_height, max_edge, max_tokens
    )
    rel_x, rel_y = x / resized_w, y / resized_h
    return (rel_x * original_width, rel_y * original_height)


print(to_original(462, 653.5, 1075, 1520))  # (537.5, 760.0)
```